**Write-time validation of `model` and `environment_id`**

`model` and `environment_id` are validated once, at the moment a request writes them. The first is the default model for sessions and the second is where sessions run. After the write, the Claude Tag API (beta, Claude Enterprise organizations only) doesn't check them again. If the model or the environment changes afterward, responses continue to return whatever value was stored.